Scoped file operations and resource semantics that resemble a filesystem appear on the Model Context Protocol (MCP) roadmap under Improved Primitives. That is the priority area of the Core Primitives Working Group too, but the Core Primitives group currently focuses on tool results. The file and resource work is carried out by a related group, the File Uploads WG (Working Group).